**Which timer ended a Claude Code recording**

Two timers can end a tap-to-record voice dictation in Claude Code, and the footer names the one that ran out. When a recording lasts a full 10 minutes, the text is `dictation stopped at its 10m limit`. When 60 seconds pass without any recognized word, the text is `dictation stopped after 1m with no new words`. A user who was actually talking during that minute should turn to the troubleshooting fixes for `No speech detected`.